**Decision guide: which part of the Skill 8 package to use**

The Complete Project Package, produced by Skill 8 (Integration and Synthesis) of the scientific-problem-selection skill in the Bio-Research plugin, has three documents: an Integrated Project Plan, Communication Materials and Living Documents. The situation determines which one applies.

**You need the full plan.** Use the Integrated Project Plan, which runs 4-6 pages and contains the timeline, milestones and resource requirements.

**You need to explain the project.** Communication Materials hold the three formats that Skill 8 prescribes, along with talking points for different audiences.

- With one minute, deliver the elevator pitch from its script.
- When something written is wanted, provide the 1-page summary.
- With five minutes, give the 3-slide presentation. Slide 1, The Opportunity, presents the setting and problem statement, one key figure and why the work matters. Slide 2, Your Approach, shows the new angle, key experiments, what makes the work feasible and highlights of the decision tree. Slide 3, Impact and Timeline, sets out what you will learn or enable, success metrics, milestones and your advantage. Keep text minimal, though bullets are fine. Use strong visuals, tell a story rather than cataloging facts, and let passion show.

**The project is under way.** Turn to the Living Documents.

- If you are stuck, revisit the parameter strategy.
- In a crisis, consult the adversity playbook.
- Each quarter, review the risk assessment.
- Update the decision tree regularly.